**I never added any connectors to my new Claude Code scheduled task, so it can't post to Slack or edit tickets, right?**

It may be able to. A new cloud scheduled task (research preview) includes all of your connected MCP connectors by default, and Claude can use an included connector during a run for writes as well as reads. If Slack and your issue tracker are connected, they're in the task until you take them out. While creating the task, expand **Advanced settings**, open the **Connectors** tab, and remove each connector the task has no use for. Connector actions go through your linked accounts and appear as you.